Lucía is writing type definitions for a school timetable generator built on the Model Context Protocol (MCP). Her status-update type marks every property as mandatory, so her parser throws whenever an update arrives with no overall count or description.

The MCP 2026-07-28 specification is looser than her type. `ProgressNotificationParams`, the params of a `notifications/progress` notification, requires only two fields: `progressToken`, of type `ProgressToken`, and `progress`, a number. The other three are optional: `total` (a number), `message` (a string) and `_meta` (a `NotificationMetaObject`).

```typescript
interface ProgressNotificationParams {
  _meta?: NotificationMetaObject;
  progressToken: ProgressToken;
  progress: number;
  total?: number;
  message?: string;
}
```

After Lucía marks `total`, `message` and `_meta` as optional, an update holding just `progressToken` and `progress` passes her parser, while one lacking either of those two is still rejected.